# PHP type declarations as a schema language for Claude structured outputs

With structured outputs, a request to the Claude API carries a JSON schema that describes the shape of the reply. In the Claude PHP SDK, a class can supply that schema, because the SDK reads native PHP 8 property types and translates them.

The four scalar types translate directly. A `string` property is described as `"string"` and a `bool` property as `"boolean"`. JSON Schema has its own words for the numeric types, so `int` is written `"integer"` and `float` is written `"number"`.

Two further declarations control structure. When a property's type is a class that implements `StructuredOutputModel`, the property becomes a nested object. When the type has a leading question mark (`?type`), the field is optional. A property that cannot hold null is always required.

Arrays need more care, since the type `array` says nothing about its elements:

```php
use Anthropic\Lib\Concerns\StructuredOutputModelTrait;
use Anthropic\Lib\Contracts\StructuredOutputModel;

class Ingredient implements StructuredOutputModel
{
    use StructuredOutputModelTrait;

    public string $name;
    public float $grams;
}

class Recipe implements StructuredOutputModel
{
    use StructuredOutputModelTrait;

    public int $servings;
    public ?bool $vegetarian;

    /** @var Ingredient[] */
    public array $ingredients;

    /** @var string[] */
    public array $steps;
}
```

Both array properties map to `"array"`, but only `$ingredients` receives an `items` schema, the part that describes each element. The SDK adds `items` solely for elements that are themselves a `StructuredOutputModel`. The docblock above declares that element type, and the attribute `#[Constrained(itemClass: Ingredient::class)]` would do the same job. The `string[]` docblock on `$steps` names a scalar, so that property is emitted as an unconstrained `{"type":"array"}`, and an `int[]` array would be treated identically.